To run a hook only when a Claude Code session moves to particular models, match on the destination model. An exact name like `claude-opus-5` picks one model, `claude-opus-4-6|claude-opus-5` picks either of two, and the regular expression `.*opus.*` picks any name containing `opus`. The comparison uses the canonical name Claude Code derives from `to_model`, and it applies to the `PreModelSwitch` and `PostModelSwitch` events.

```json
{
  "hooks": {
    "PostModelSwitch": [
      {
        "matcher": ".*opus.*",
        "hooks": [
          { "type": "command", "command": "/path/to/after-switch.sh" }
        ]
      }
    ]
  }
}
```